**Personal connector**

A personal connector is a tool a user adds to their own claude.ai account, such as Gmail, Google Drive, or a custom MCP server. Personal connectors are listed under **Customize > Connectors** at `claude.ai/customize/connectors`. They differ from Claude Tag connectors, which an admin adds for Claude Tag, the second generation of the Claude app in Slack.